**Q: What formula does the trade-study-report skill use to put measured values like mass or stiffness on a common scale?**

Ratio normalization is the default for a measured criterion in the trade-study-report skill of the Claude for Manufacturing plugin, because proportions survive it. The formula depends on which direction is better:

```
lower is better:   best ÷ value
higher is better:  value ÷ best
```

With two variants of 0.351 kg and 0.418 kg, where lower mass is better, the lighter one scores 0.351 ÷ 0.351 = 1 and the heavier scores 0.351 ÷ 0.418, about 0.84. Claude is told to name the method on the table. It uses another method only where the user asks for one, and it says which.